**The Unreal guide in the Zoom plugin was checked against the 6.1.5 package on Unreal 5.4.3, right?**

Yes. The Meeting SDK Unreal Guide in the partner-built Zoom plugin (in Anthropic's knowledge-work-plugins GitHub repository) records in its validation snapshot that the local package checked was `zoom-meeting-sdk-unreal-engine-6.1.5-full`. It lists the engine version for that package as `UE v5.4.3`, and notes that the package came with a sample project. If your own Zoom Meeting SDK package or Unreal Engine version differs from those, keep in mind that the same guide advises validating wrapper version alignment before coding.